# Design note: default files versus manifest keys in a Claude Code plugin

Claude Code finds a plugin's components in default locations, and the manifest at `.claude-plugin/plugin.json` can point to others. The two interact differently for each component, which shaped the layout of our plugin, `my-plugin`.

**Agents stay in `agents/`.** We group subagents by topic and want the grouping visible in their names. Claude Code scans that directory recursively and joins plugin, subfolders, and file name with colons, so `agents/review/security.md` becomes `my-plugin:review:security`. The manifest route loses the grouping. An entry such as `"agents": "./custom/review/security.md"` produces `my-plugin:security`, with no folder segments, and the key replaces the `agents/` scan.

**Hooks have one home.** Hooks are actions that run automatically on lifecycle events. Those in `hooks/hooks.json` load alongside those in the manifest's `hooks` key, and neither set displaces the other. We use only the file, whose top-level `"hooks"` key holds the same structure as `hooks` in `settings.json`.

**MCP servers go in `.mcp.json`.** The manifest's `mcpServers` key accepts an inline map of servers, a path to a JSON file, or an array containing those. If a server there shares a name with one in `.mcp.json`, the manifest's definition wins. We define each server name once so that no override is hidden.

**The plugin name should be distinctive.** If a user enables two plugins with an identical name, only one has its `hooks/hooks.json` hooks registered and the other's are omitted. A note in `/plugin` tells the user, but a unique name avoids the clash.